An engineer at a freight-tracking company moved his Claude workspace definitions out of the main Terraform configuration and into a reusable module. Now `terraform init` fails, and Terraform is looking for a provider called `hashicorp/anthropic`, which he never asked for.

The cause is a missing declaration inside the new module. With the Anthropic Terraform provider, each module that uses the provider's resources or data sources has to name the provider's source in its own `required_providers` block. A declaration elsewhere in the configuration doesn't cover the module. When the line is absent, Terraform searches for `hashicorp/anthropic` and initialization fails.

He fixes it by giving the module's `required_providers` block an entry for the provider that contains this line, and then running `terraform init` again:

```hcl
source = "anthropics/anthropic"
```